An AWS administrator reviewing logs after a colleague has checked an encryption key in Claude may notice a set of access-denied errors. If the key is an AWS KMS key set up for customer-managed encryption keys (CMEK) on Claude Platform or Claude Enterprise, four such errors per check are expected. They are written to CloudTrail, and filtering them out is possible.